On his first week handling customer data requests, a support lead at an online bookstore wonders what his first reply should say when he has nothing to hand over yet.

The acknowledgment letter template in the dsar-response skill, part of the privacy-legal plugin in Anthropic's claude-for-legal repository, covers this first reply to a Data Subject Access Request (DSAR). It opens by confirming the request type and the date it arrived:

```markdown
We received your [access / deletion / portability / correction] request on [date received].
```

Next comes a one-sentence restatement under "Your request, as we understand it." The letter then gives a target date for the substantive response. That date can be no later than the applicable regime's statutory deadline, and if the team's internal SLA (its own response commitment) is tighter, the letter uses that instead. The draft goes to an attorney for review before anyone sends it.